A teaching assistant named Marco is preparing a starter project for a university course in which students will call Claude from JavaScript. Searching npm, he sees many packages with similar names, and he wants the setup sheet to give one exact command.

The library he needs is the Anthropic SDK for TypeScript, which gives server-side TypeScript or JavaScript applications access to the Claude API. On npm its name is `@anthropic-ai/sdk`: the scope is `@anthropic-ai` and the package within it is `sdk`. The line for the setup sheet is:

```sh
npm install @anthropic-ai/sdk
```

Students use the same name when they import the library:

```js
import Anthropic from '@anthropic-ai/sdk';
```

Marco also adds a note on versions. Students on Node.js need version 20 LTS or later, in a release that has not reached end of life, and those writing TypeScript need version 5.0 or later.